# Claude Mythos under the Cyber Verification Program: availability and usage

All three tiers of the Cyber Verification Program (CVP), Anthropic's program for verified security professionals, include Claude Mythos models such as Claude Mythos 5.1 and Claude Mythos 5.2. How a participant pays for Mythos usage, and when it becomes available, depends on where they use Claude.

**Subscription plans.** Usage rules for Mythos models are the same as those for Claude Fable models. A Pro subscriber can use Mythos only with usage credits. Max and Ultra subscribers have an allowance that Mythos and Fable models draw on together, worth up to 50% of the weekly usage limit. That allowance is not extra capacity, because the same usage counts toward the regular limits too. Once it is spent, the subscriber either continues on usage credits, provided they are turned on, or changes to another model.

**Cloud partners.** Approval does not bring Mythos immediately. Access starts roughly five business days after the CVP decision. Where the organization has a committed contract with Anthropic, provisioning also waits on two actions in order. The organization fills in a short form sent by its account team, and it then accepts the private offer in its cloud marketplace.

**Amazon Bedrock.** This platform has a narrower entry condition for now. CVP on Bedrock is open only to organizations holding a data retention exemption, for Claude Fable or Claude Mythos models, that covers CVP. The reason is that CVP by default depends on human review of automated safety flags, which Bedrock does not yet support. An organization unsure about the reach of its exemption should ask its Anthropic account team.